Returning from a day of teaching, a geometry professor named Olumide glances at his terminal and wants to learn in a few seconds whether the run settled his problem or only part of it.

The solo skill of the math-proof plugin for Claude Code shapes the closing message for that purpose. Once `proof.md`, the self-contained write-up in the run directory, has been written, Claude is to reply briefly with two things. The first is where `proof.md` is. The second is whether it resolves the problem completely or, if it does not, what it leaves open, given in `proof.md`'s own words. Olumide reads that short reply to see the status of the attempt, then opens the file at the stated location for the arguments, which the skill requires to be written out there in full.